Social Ads by OG: TikTok, LinkedIn, Meta, Snapchat, Pinterest & Reddit Ads is a plugin listed in the Claude marketplace. Its listing says it lets a user create, manage and report on advertising inside Claude for six platforms: TikTok Ads, LinkedIn Ads, Meta Ads (which takes in Facebook Ads and Instagram ads), Snapchat Ads, Pinterest Ads and Reddit Ads. The plugin works on the user's live ad accounts.